**I've been the one rolling out Claude Code on our cloud account for a while now: handing out credentials, pushing config to laptops, building reports on spend. Which parts of that would the Claude apps gateway take over?**

All three of those jobs are the ones Anthropic says the Claude apps gateway replaces. The first is a cloud credential for every developer. The second is settings pushed to every laptop. The third is separate tooling to see who spent what. In their place, the self-hosted gateway offers corporate single sign-on (SSO) login with role-based access, centrally enforced policy, and per-user cost attribution for Claude Code running on Amazon Bedrock, Google Cloud, or Microsoft Foundry.